**Q: New to Claude Code. I tried to reopen yesterday's interactive chat by ID and got "No conversation found with session ID". I don't remember which project folder I was in. How can I browse for it?**

Use the session picker, the list of saved sessions you can choose from. Open it by leaving off the ID:

```bash
claude --resume
```

Press `Ctrl+A` to widen the picker to every project on this machine, then select your session. You don't need to retype the ID, which also rules out a typo.

This works for interactive sessions. Sessions created with `claude -p` or the Agent SDK don't appear in the picker, so for those you check the `session_id` the original run printed.